After an office reshuffle at an architecture firm, a dozen handsets stay on their desks while the people move. Tomás, the office systems administrator, needs to detach each handset from its old owner and attach it to the new one. In the Zoom Phone API this is done through the device's `extensions` path, with one operation for each direction.

```
DELETE /phone/devices/{deviceId}/extensions/{extensionId}
POST   /phone/devices/{deviceId}/extensions
```

The DELETE call, `deleteExtensionFromADevice`, unassigns an entity from the device, and its path names both the device and the extension. The POST call, `addExtensionsToADevice`, assigns an entity to a device, and its path needs only the `deviceId`. Both are listed under Phone Devices in the Zoom Phone reference of the Zoom plugin in Anthropic's knowledge-work-plugins repository, with `https://api.zoom.us/v2` as the base URL.